The model check is the first test the Claude API applies to a replayed `thinking` block: it asks whether the model now handling the request reads blocks from the model that produced it. With Claude Haiku 5.5 as the reader, blocks from Claude Sonnet 5, Claude Opus 4.8, Claude Haiku 4.5 and earlier models pass. Blocks from Claude Opus 5, Claude Opus 5.5, Claude Sonnet 5.5, and every Claude Fable or Claude Mythos model do not.